An organization may want Claude to reach its internal systems from Slack channels without saving a key or password in Claude. Claude Tag handles this by having the agent present a signed identity token with a short lifetime in place of a stored credential. The identity being proved is Claude's agent identity, the one Claude Tag uses in channels instead of acting as a person. The feature that provides this is called Federated agent access.